A chief executive of a regional bank has approved an AI program and assumes the technology team will handle the rest. Her chief of staff thinks she needs to be visibly involved and wants an example to show her.

He brings up Norwegian Bank Investment Management (NBIM), manager of Norway's sovereign wealth fund, which deployed Claude to all 700 employees. Anthropic's financial services guide to building autonomous AI agents says CEO engagement proved critical to that effort. The method it describes is simple: leadership regularly asked employees, "How have you used AI today?" The purpose of the repeated question was to drive cultural adoption across the organization. For the chief of staff, it is a concrete habit he can suggest, drawn from a case where the guide credits involvement from the top as a critical factor.